**Where the Windows app keeps its data**

A technician at a small architecture office has a note of the folder that Claude Desktop uses on each Windows machine. After an update, the data is no longer where her note says.

Version 5.1231.0 of Claude Desktop, dated 2026-11-10, changed the Windows app to keep its data here:

```
%LOCALAPPDATA%\Claude-Data
```

New installs start in that folder on Windows 10 21H2 or later and on Windows Server 2022, as on Windows 11. Existing data moves there on Windows 10 21H2 or later, which explains what she saw on the office's updated PCs.

Two cases were left unchanged by the release: the Microsoft Store version of the app and third-party deployments. Her note stays valid for any machine in one of those groups.